`git status`, `git diff` and `git log`, when Claude runs them in Claude Code 2.1.349, ask first in one situation: you trust only a folder inside the repository. Auto mode is the exception. To avoid the question, trust the repository's top folder, or use `--add-dir ~` if that folder is your home. On Windows, the same release changed auto mode to assume you have uncommitted work when `git` comes from Cygwin or MSYS2. Putting Git for Windows first on `PATH` lets it check.